# Comparison: MCP Maintainer and Core Maintainer duties

SEP-2148, the MCP Contributor Ladder (Final, created on 2026-01-15), separates area work from project-wide decisions in the Model Context Protocol (MCP) project.

**Maintainers work within an area.** They keep tests stable and documentation current, run release processes and milestone planning for their scope, and review escalated decisions in good time. They mentor Members, develop future Maintainers, join governance discussions, and stay active on GitHub issues and Discord. Engaging with the area's ecosystem and stakeholders is part of the job, as is representing MCP externally when appropriate.

Preparation reflects that load: at least 6 months as a Member with sustained, high-quality contributions, leadership in working groups or significant initiatives, and completed security and governance onboarding. A candidate must put MCP's interests ahead of an employer's or organization's, know the vision, roadmap and design principles deeply, and understand how the area shapes real-world AI integration and model interaction patterns.

**Core Maintainers work across the project.** They make final technical decisions on contested or cross-cutting issues, steward vision and design principles, and decide governance and policy. Their duties include external representation, succession planning, community health, restraint and sustainability in protocol evolution, and participation in Core Maintainer meetings and meetups.

**The roles meet at proposals.** Maintainers ensure that whatever reaches Core Maintainers is refined, well considered, and accounts for ecosystem-wide impact.

**Presence is part of the senior role.** A Core Maintainer who takes no part in governance or technical decisions for 6 months may be moved to emeritus status, used for inactive role holders, after review by Lead Maintainers (the founders' role). Core Maintainers are expected to communicate reduced availability proactively.